While testing a customer-service bot built on Claude, a freelance developer named Tomás notices two odd things. A role-play framing gets Claude to set aside its usual refusals, and a line of text hidden in a pasted email makes it follow instructions that didn't come from the user. He keeps both in a personal notes file and wonders whether Anthropic wants to hear about either.

Anthropic does want both reports. The first is a jailbreak and the second is a prompt injection, and Anthropic names both as model safety issues, along with harmful outputs. All three kinds go to the Model Safety Disclosure Program on HackerOne. Before submitting, Tomás should check the program policy for scope, reporting guidelines and the contents expected in a report. The program pays no monetary rewards, since it is not a bug bounty.